**`display: "summarized"` and reasoning summaries across Opus versions**

`"summarized"` is the value of the `display` field of `thinking` that makes Claude Opus 5.6 return summaries of its reasoning in Messages API responses. Without it, Claude Opus 5.6 provides no reasoning summaries. This differs from Claude Opus 4.6, 4.5 and 4.1, which summarize their reasoning by default whenever thinking is on. The Python setting is:

```python
thinking = {
    "type": "adaptive",
    "display": "summarized",
}
```